**The Trusted badge in Extensions info**

**Extensions info**, part of the MCP Inspector web client's Server Card display since version 2.21.0, lists each `extensionsInfo` entry found on a card's remotes and gives each one a badge. A Server Card is a static JSON description of a remote MCP server. The **Trusted** badge has three conditions: the card came over HTTPS, it came from the remote URL's own origin, and no cross-origin redirect was involved. The Inspector only ever uses trusted entries, for example when its Events webhook receiver uses signing keys.